A developer at a restaurant-reservation service has rerun the same Terraform apply three times. Each attempt fails because a bucket with the chosen name exists in someone else's AWS account, and he can find no new resources in his own.

More retries won't change the result. He is creating customer-owned storage for Enterprise Frontier Safeguards (EFS, in beta), the Amazon S3 bucket in his account that will hold a Claude workspace's Sealed Safety Data. When another AWS account has the name, Terraform creates nothing at all, which explains why no new resources appeared.

The way out runs through the Claude Console. He deletes the storage destination that carries the taken name, then connects a new storage destination with a different bucket name. The **Connect storage** dialog produces commands for that new destination, and he applies with those commands in place of the ones he used before.